**Writing the cover note for a Google Cloud customer**

"Do the Google Cloud steps only, use the file and commands we've attached, and come to us if something fails." A note along those lines sets the boundary for a customer creating their own Cloud Storage bucket for Enterprise Frontier Safeguards (EFS) on Claude Platform. Attach the Cloud Storage setup steps and the Terraform file. The customer's user profile ID travels in the last item, the two `terraform` commands from the Claude Console.